A freelance developer has an agent build features for a client's booking site. He does not want the builder grading its own output, and he does not want the grader altering any files.

The anthropics/cwc-long-running-agents repository offers a fresh-context evaluator for this. It is a separate subagent, defined in `agents/evaluator.md`, that has no Write/Edit tools and grades the work from a context window that never saw the build. No hook enforces this step. The developer, or his wrapper script, has to invoke it:

```bash
claude --agent evaluator -p "<review prompt>"
```

The evaluator returns `PASS` or `NEEDS_WORK` with specific findings. For the Agent SDK, the repo's README lists the `evaluator_optimizer.ipynb` notebook in the claude-cookbooks repository as the equivalent.